**Q: Of all the checks the invention-intake skill runs, which one is the trickiest to get right?**

By the skill's own description, it is Screen 3, subject-matter eligibility under § 101. The `/ip-legal:invention-intake` skill, part of the ip-legal plugin in Anthropic's claude-for-legal repository, gives an invention disclosure a first-pass screen. Screen 3 asks whether the invention is an abstract idea, a law of nature or a natural phenomenon. The skill calls this "the hardest screen, the most litigated, and the one most likely to require a specialist read," and it tells Claude to flag anything borderline for specialist review. The overall screen is not a patentability opinion and never concludes that an invention is patentable.